An `external_storage.failed` or `external_storage.recovered` event from Claude Platform organization webhooks (beta) identifies the customer-owned storage bucket in `data.id`, a value starting with `estrg_`. Next to it are `data.type` and `data.organization_id`:

```json
{
  "type": "event",
  "id": "whe_2b7e9d4c1a6f8035e2d9b6c3a0f51e84",
  "created_at": "2026-12-02T06:41:19.305127Z",
  "data": {
    "type": "external_storage.failed",
    "id": "estrg_01SDCCSbTxrXDpWc1phhtcfK",
    "organization_id": "org_011CZkZBj9RsYd3wNcHvKq6t"
  }
}
```

The payload gives no reason for the failure and lists no workspaces that use the bucket.